Lei 14.063/2020 and MP 2.200-2/2001 are the Brazilian legal instruments cited in the Claude marketplace listing for RIA Sign, a plugin that collects electronic signatures over WhatsApp. By that listing's own account, signatures gathered with the plugin conform to Brazilian law, with two levels named: simple and advanced.